For reporting on hiring in Greenhouse, Claude can retrieve several kinds of data: EEOC and demographic data, AI opt-out statuses, and rejection details. The Claude marketplace places this retrieval under the heading "Reporting and compliance". It is one of the capability areas listed for the official Greenhouse MCP server, which connects Claude to an entire Greenhouse recruiting workspace.